**How to approach an embedded Zoom meeting with the Zoom plugin for Claude**

These steps draw on the meeting-links-versus-embedding guide in the Zoom plugin, a partner-built Claude plugin in Anthropic's knowledge-work-plugins repository. They apply to a developer who is considering placing a Zoom meeting inside an application.

1. **Confirm that the Meeting SDK fits.** The guide recommends the Zoom Meeting SDK in two situations: when you must embed a meeting inside your app, and when you need SDK-level control over the experience. Check your requirements against both before going further.

2. **Begin with the `zoom-rest-api` skill.** The guide lists two plugin skills for this use case and numbers them. This one is first, and it covers creating meetings and understanding what `join_url` is. The name `join_url` refers to the meeting link in Zoom's REST API.

3. **Check your design for a known error.** One mistake that the guide flags as common is treating the REST `join_url` as a way to join a meeting via the Meeting SDK. If your plan relies on the meeting link to join through the SDK, revise that part of it.

4. **Continue with the `zoom-meeting-sdk` skill.** It comes second in the guide's order, and its stated purpose is to embed meetings correctly.

The guide's skill table can be summarized as follows.

| Order | Skill | What it is for |
|---:|---|---|
| 1 | `zoom-rest-api` | Creating meetings and understanding `join_url` |
| 2 | `zoom-meeting-sdk` | Embedding meetings correctly |